**Q: When I attach a folder to Cowork, Claude works on a copy, right? I figured my originals stay untouched until I export something.**

No, Claude works on the real folder. In Claude Desktop on Claude for Government, attaching a local folder to a Cowork session makes the entire folder available to that session's sandbox, a local virtual machine, as a filesystem mount. Any change Claude makes is written directly to the folder on disk. If Claude edits a report inside the attached folder, the file on your drive is the one that changes. Because the whole folder is mounted, check what it contains before you attach it.